Ingrid, a finance analyst at a medical device maker, is sorting her ledger accounts into groups before pasting them to Claude. She is unsure where engineering salaries, advertising and loan interest will land on the finished statement.

The income statement template in the financial-statements skill of Anthropic's finance plugin (knowledge-work-plugins repository) divides two blocks into three lines each. Operating expenses are split into research & development, sales & marketing, and general & administrative. Other income (expense) is split into interest income, interest expense, and other, net. Interest expense amounts for the current and prior periods are shown in parentheses:

```
OTHER INCOME (EXPENSE)
  Interest income             $XX,XXX    $XX,XXX    $X,XXX     X.X%
  Interest expense           ($XX,XXX)  ($XX,XXX)   $X,XXX     X.X%
  Other, net                  $XX,XXX    $XX,XXX    $X,XXX     X.X%
```

Ingrid's loan interest therefore appears under other income (expense), outside the three operating expense lines.